The Subject prefix, shown in the Claude Tag **Connect a gateway** dialog as `wimse://identity.anthropic.com/org/<YOUR_ORG_ID>/agent/`, is the test for pinning any subject found in the Claude Tag gateway sample's authorization log. Pinning means adding an exact-match entry under `principals`. A logged subject should be pinned only if it starts with the organization's prefix, whatever rejection reason was logged beside it. The reason only compares the subject with the config, so it does not replace the prefix check.